A caseworker calls the help desk at a housing authority. She clicked **Connect** in Claude Desktop for the agency's case search service and saw "Connection to server failed. You can try again." Ines, the technician on duty, needs somewhere to begin.

The service reaches staff through a Claude for Government connector, a link between Claude and the service's MCP server. Three checks come first:

1. The caseworker's device can reach the server's address.
2. The app registered with the sign-in provider lists the redirect URI, which for Claude Desktop is `http://127.0.0.1:53280/callback` unless the connector's **Callback port** or **Callback host** was set differently.
3. No other program on the device is using the callback port.

Other causes are possible, but Ines works through these three before looking further.